**Microsoft Edge DevTools Preview**

Microsoft Edge DevTools Preview is a Microsoft Store app that lists all attachable WebView2 targets, including Office add-ins. The debug command of Anthropic's `claude-for-msft-365-install` plugin names it as the fallback for inspecting the Claude Office add-in on Windows when Office runs on WebView2 (Chromium). Normally, right-clicking inside the task pane and choosing **Inspect** is enough, with no settings to enable beforehand. When that entry is absent, install the app, launch it, find the add-in's URL in the target list and click to attach.